**Quoting on an unconfirmed model**

Hours labelled as resting on an unconfirmed model appear in a quote when the estimator has explicitly said to price from the model without confirming it. The quote is allowed to go ahead on that basis, but the label applies to every hour produced this way, and the name of the person who gave the instruction is entered on the internal sheet. In the Claude for Manufacturing plugin's `rfq-to-quote` skill, this explicit instruction is known as a Gate 3 override.